**`.claude-plugin/marketplace.json` in a directory marketplace**

`.claude-plugin/marketplace.json` is the manifest at the root of a directory marketplace, the local folder from which Claude Code loads an organization's mod (a plugin that runs code inside Claude Code). It lists the plugin by a path relative to that root:

```json
{
  "name": "acme-tools",
  "owner": { "name": "Acme" },
  "plugins": [
    { "name": "acme-guard", "source": "./plugins/acme-guard", "description": "Acme policy mod" }
  ]
}
```

The plugin sits in that subfolder, `plugins/acme-guard/`, and contains `.claude-plugin/plugin.json`, `hooks/hooks.json` and `hooks/register.js`.